**Q: New 1L here, a bit nervous. If I run the cold-call prep skill from Anthropic's Law Student plugin, what actually happens from start to finish?**

After loading your profile, `/law-student:cold-call-prep` (from anthropics/claude-for-legal) identifies the reading: case name and citation, professor, class and syllabus context. Next it predicts 6-10 likely questions across Facts, Holding, Reasoning, Application and Policy, weighted to your professor's known tendencies.

Then comes the drill. The skill directs Claude to ask a question, wait for your answer, push back, and narrow the question when you're stuck, all without giving you the answers. The session ends with a post-drill summary that sorts the questions into strong, shaky and missed, and lists what to re-check before class.